At the start of term, Henrik has to set up 240 parent-teacher video calls for a school, and he plans to generate all of them overnight under one staff member's Zoom account. Before writing the job he wonders whether one account can create that many in a day. The meeting-automation guide in the partner-built Zoom plugin for Claude lists a Zoom REST API limit for creating or updating meetings of 100 per user per day.

Under that figure, 240 meetings for a single user do not fit into one day, so Henrik splits the work over at least three. The limit covers updates as well as creation, which matters if he later changes start times or durations in bulk. For details, the guide links to Zoom's rate-limit documentation at https://developers.zoom.us/docs/api/rest/rate-limits/.